A team that wants Claude Sonnet 5.6 to think less deeply on routine lookups cannot stop the thinking or cap it at a token count. Claude Opus 5.6 and Claude Opus 5.5 follow the same rule. In C#, a request carrying `ThinkingConfigDisabled` fails with a 400 whatever the effort, and so does one carrying a thinking budget. What remains adjustable is the depth of thinking, which starts at `medium` on these models when nothing is specified. The Anthropic C# SDK exposes that control as `OutputConfig.Effort`.